Reviewing a pull request for an orchestra's staff roster export, a colleague objected: "This asks for 20 people, and we have 300." The Python code read the orchestra's Claude Enterprise (claude.ai) organization through the Admin API:

```python
client = anthropic.Anthropic()

users = client.organization.users.list(limit=20)

for user in users:
    print(f"{user.id}: {user.email} ({user.role})")
```

The export is complete as written. In the Anthropic Python SDK, iterating with `for user in users:` makes the SDK request further pages as the loop advances. The `limit` value sets how many members arrive per page and places no cap on the total, so all 300 are printed.

Members come back newest first, and each record has `id`, `email`, `name`, `role` and `added_at`. The client reads an Enterprise Admin API key from the `ANTHROPIC_API_KEY` environment variable, and listing members needs the `read:members` scope or the read-only `read:org_audit` scope.